**Our lab network blocks downloads.claude.ai. Can we still roll out Claude Desktop there?**

Yes, with the offline installer. It's built for installing Claude Desktop on third-party (3P) on networks that can't reach `downloads.claude.ai`, such as an air-gapped site. You download it on a connected machine and carry it across your network boundary. Packages exist for Windows (`.msix`), macOS (`.dmg`) and Ubuntu Linux (`.deb`, beta).

If some machines already run the standard package, you can also replace it with the offline package on Windows or Linux. On Windows, the replacement steps depend on which package versions are installed and provisioned, so list those first and don't remove anything up front.